An outsourced accountant keeps the books for several crypto clients and switches access tokens between them during the day. Her worry is closing a bill in one client's ledger while believing she is working in another's.

The `tres-invoice-bill-matching` skill, in the TRES Finance plugin for Claude Code, addresses this with its first ground rule: identify the organization first. It tells Claude to begin by calling `get_viewer` and then to state the result in the form "You're connected to {orgName}.", with the organization's name filled in. The skill's reason is that this makes mistakes recoverable when someone has the wrong token. If the name shown belongs to a different client, the accountant learns it at the start of the session, before any invoice or bill has been matched to a blockchain transaction.